**Q: Can I send `user.tool_result` in any Managed Agents session to hand back a tool's output? I figured it was the general way to return results.**

It isn't general. In the beta Managed Agents API, `user.tool_result` is the event a client sends to provide the result of an agent-toolset tool execution, and it is valid only on `self_hosted` environments. In those environments, sandbox-routed tools are executed by the client rather than the server, which is why your code has a result to report. Its `tool_use_id` refers to the `agent.tool_use` event being answered. If your environment is not `self_hosted`, this event is not valid there. Custom tool results have their own event type, `user.custom_tool_result`, so don't confuse the two.